**Q: I'm new to this and filling in the header of the skill template from Anthropic's single agent loop kit. I figured the description should be a thorough technical paragraph, so nothing gets missed. Is that the idea?**

No, the template asks for something much shorter. Its `description` field holds one or two sentences that say what the skill covers and when to load it, phrased in the words a user would use. It also has to be distinct, which the template puts as "Must not sound like any other skill." The other frontmatter field, `name`, should be short and in kebab-case, meaning lowercase words joined by hyphens, like the placeholder `short-kebab-case-name`. Both fields sit at the top of `skill/templates/skill-template.md` in the anthropics/single-agent-loop-kit repository.